Building apps with a new model lets engineers feel where it has become stronger and where it breaks, and Lovable's name for this practice is "vibe checks." Anthropic reported on February 9, 2026 that these formed one of two tracks when Lovable tested Claude Opus 4.6 before its public launch. The structured picture came from the other track, made up of design benchmarks and complex task evals.